# Decision guide: irregular timesheet entries in payroll-prep

The payroll-prep skill belongs to Anthropic's Small Business plugin (repository anthropics/knowledge-work-plugins). During timesheet intake it has Claude normalize hours, meaning that it rewrites them as daily rows for each worker. Three kinds of entry do not fit cleanly, and the skill gives each its own treatment.

**Does the shift begin on one calendar day and end on the next?**
Check the business owner's policy first. If that policy says how to date a shift that crosses midnight, use it. If it does not, the shift belongs to its starting day.

**Do two entries for the same person cover some of the same time?**
These are overlapping entries. The skill tells Claude to flag them and never to merge them automatically. If one worker has an entry from 8:00 AM to noon and another from 11:00 AM to 3:00 PM on the same date, the pair is flagged rather than combined into one shift.

**Is there a clock-in time but no clock-out time?**
Record the hours as unknown. The skill rules out an estimate. If the owner later fills in the missing punch and Gusto is the payroll source, it is written with the `record_time` tool, using owner-stated times only, shown first.

| Entry | Treatment | Policy exception stated? |
|---|---|---|
| Crosses midnight | Dated to the day it started | Yes, the owner's policy can say otherwise |
| Overlap for one person | Flagged, never merged automatically | No |
| In with no out | Hours unknown, not estimated | No |

Only the midnight case has a default answer that settles the row. The other two leave the entry marked, either with a flag or with unknown hours.